**Finding plugin IDs and where a Claude Tag Bundle keeps them**

Your organization's plugin IDs come as a paginated list from the Plugins API, unless the organization has HIPAA readiness enabled, in which case that API is unavailable. On a Bundle in the Claude Tag API (beta, for Claude Enterprise organizations only), the plugins live in one field whose casing depends on the client. Go writes `PluginIDs`, PHP writes `pluginIDs`, C# writes `PluginIds` and Java writes `pluginIds`. The JSON name behind all of them is `plugin_ids`.